**My EFS storage script worked earlier and now gets a 401**

*Odd one. My Admin API script for Enterprise Frontier Safeguards customer-owned storage ran fine this morning. I came back to it later, changed nothing, and now I'm getting 401 errors. I figured the token would keep working indefinitely once I'd exported it.*

It won't. The `org:admin` access token that these requests use is short-lived, so a value you exported earlier can stop working. When a request comes back with a 401 error, get a new token and put it in `ANTHROPIC_AUTH_TOKEN`, then retry.

You'll see this whichever client you use for Enterprise Frontier Safeguards (EFS, in beta) storage setup: cURL, the `ant` CLI, or an Anthropic SDK. If you script the setup, plan on replacing the token after a 401.